A startup idea prototyped over one weekend gave a designer a fully functional demo that impressed a venture capital investor during a pitch. In a separate case, a concept that had long been shelved returned to a company's conversation once someone made it interactive. Both stories came from early users and appear in Anthropic's Figma case study, and in both the tool was Figma Make.